Oluwaseun manages a meeting assistant product, and customers keep asking why it went quiet partway through a call. He wants to tell them whether the host, a participant or an administrator ended it.

Zoom RTMS, the protocol that sends meeting media to a client, has an enum for this called `RTMS_STOP_REASON`. In the RTMS data types reference of the Zoom plugin for Claude (anthropics/knowledge-work-plugins), it runs from 0, `UNDEFINED`, to 26, and the reasons are prefixed `STOP_BC_`. The ones tied to hosts, users and apps include:

```
1   STOP_BC_HOST_TRIGGERED
2   STOP_BC_USER_TRIGGERED
3   STOP_BC_USER_LEFT
4   STOP_BC_USER_EJECTED
5   STOP_BC_HOST_DISABLED_APP
6   STOP_BC_MEETING_ENDED
7   STOP_BC_STREAM_CANCELED
9   STOP_BC_ALL_APPS_DISABLED
20  STOP_BC_RECEIVER_REQUEST_CLOSE
23  STOP_BC_ADMIN_DISABLED_APP
```

With these he can tell a user who left the meeting (3) from one ejected by the host (4), and a host disabling the app (5) from an admin doing so (23). Value 20 means the receiver requested the close.